Two engineers at a language school disagree about which of their programs should switch on real-time captions: the instructor's app or the note-taking bot that joins as an ordinary participant. Both run on the Zoom Video SDK for Linux.

According to the Zoom plugin's video-sdk/linux skill, the session host is the one who can start and stop live transcription, the SDK's real-time speech-to-text feature. Participants receive the transcription messages through callbacks. The host works through `IZoomVideoSDKLiveTranscriptionHelper`, obtained from `getLiveTranscriptionHelper()`. Because host privilege is required, the code checks `canStartLiveTranscription()` before calling `startLiveTranscription()`:

```cpp
IZoomVideoSDKLiveTranscriptionHelper* ltt = video_sdk_obj->getLiveTranscriptionHelper();

if (ltt->canStartLiveTranscription()) {
    ltt->startLiveTranscription();
}
```

So the instructor's app starts transcription if it hosts the session, and the bot listens for the messages.